In a home design app, Claude orders a 3D room rendering that takes minutes. After the application reports that the job has started, Claude replies "Your rendering is on its way" and calls no tool. The developer's code treats that as the end of the task and drops the job.

With async tools on the Claude Messages API, this response is normal, and it doesn't end the work. After a `tool_result` with `status: "running"`, Claude may have something to tell the user, so it says it and ends its turn without calling `wait` or any other tool.

The application should keep the rendering job on its list of running calls. When the job finishes, it sends the result in a new `user` message, as a `tool_result` block with the `tool_use_id` of the original rendering call.